**Q: After I added a server tool, my Python response has several text blocks. Which one holds the schema-constrained JSON?**

The last one. When a Claude API structured-output response ends with `stop_reason: "end_turn"`, read the JSON from the final `text` block, and look values up by key because their order can vary.

```python
if response.stop_reason == "end_turn":
    json_block = [b for b in response.content if b.type == "text"][-1]
```

The `messages.parse()` method in the Python and TypeScript SDKs reads the first `text` block instead. For a request that uses server tools, call `messages.create()` with `output_config.format` and select the block yourself, as above.